`resume=` is how the server in the Claude Cookbook recipe "Hosting your agent" continues a conversation with the Python Claude Agent SDK. The value it takes is the SDK's own session ID, which a developer cannot choose. `hosting/server.py` learns that ID from the `ResultMessage` of the first turn, records it against the caller's `session_id`, and passes it to `resume=` whenever a follow-up request arrives for the same conversation.